**New to Claude Managed Agents here. When the outcome grader checks the agent's work, what does it say back, and do I need to forward that to the agent?**

An explanation comes back. In Claude Managed Agents outcomes (beta, header `managed-agents-2026-04-01`), the grader is the automatically provisioned evaluator that checks the agent's artifact against your rubric, a markdown document of criteria. Its explanation does one of two things: it summarizes which criteria passed and which failed, or it confirms that the artifact satisfies the rubric.

Forwarding isn't your job. The feedback is handed back to the agent for its next iteration. With a criterion like "Projects revenue for at least 5 years forward", a failure would appear in the explanation that the agent receives before revising.